**Claude Team plan: who controls my account and its data, me or the company?**

Your organization manages both, through the person it has designated as Primary Owner. On a Claude for Work plan, which means Team or Enterprise, the Primary Owner manages each member's Work account and all data associated with that account.

That role carries concrete powers. The Primary Owner can request access to your user data through data exports, which may contain your conversations with Claude, the files you uploaded and your usage patterns. The same person can remove your access to the account if necessary.